**Q: I work in product, and my first instinct would be to simplify the old builder's interface. Why did Hostinger decide that wasn't enough?**

Dainius Kavoliunas, Head of Product for Hostinger Horizons and the person who led that project, described the problem this way: "The steep learning curve of traditional web builders was frustrating for these less-technical users, and this technical friction was driving substantial early-stage user churn." Churn here means new users leaving soon after they start. According to Anthropic's case study, making the existing platform easier to use fell short because these users wanted something different. They were looking to describe their vision in natural language and have the site or app come to life instantly. Hostinger's answer was Horizons, a website and app builder powered by Claude.